An API with minimal customization requirements can save development effort, and Amazon Bedrock's Converse API created substantial efficiencies of that kind for one IDE maker, according to an Anthropic case study. Bedrock's standing as a fully managed AWS service, together with Claude's performance on code-related tasks in an evaluation of multiple AI models, led that company, JetBrains, to choose Claude in Amazon Bedrock.